Most changes to a food-delivery dispatch app touch a handful of files, but some refactors touch dozens. The developer wants the lead agent to reach a reviewer, a test writer or a copy of itself for everyday work, and to use only the reviewer when fanning out over many files. A Claude Managed Agents (beta) coordinator can do both, because the `multiagent_20261001` config keeps two separate `predefined_agents` lists. One sits under `subagents`, the agents spawned into their own threads. The other sits under `workflows`, for runs that handle work with many pieces. The lists can differ, as in this Python argument to `client.beta.agents.create`:

```python
multiagent={"type": "multiagent_20261001",
            "subagents": {"type": "enabled", "predefined_agents": [reviewer.id, test_writer.id, {"type": "self"}],
                          "inline_agents": {"type": "disabled"}},
            "workflows": {"type": "enabled", "predefined_agents": [reviewer.id],
                          "inline_agents": {"type": "disabled"}}}
```

Here `reviewer` and `test_writer` are existing agents, and only the reviewer is listed for workflow runs.